**Legacy status of `user_usage_report`**

`GET /v1/organizations/analytics/user_usage_report`, the Claude API endpoint that returns token usage per user, belongs to the legacy Claude Enterprise usage and cost reports. It is not the recommended starting point for new work. Anyone building a new integration should call `GET /v1/organizations/analytics/usage`, which is part of the Usage and Cost Analytics API. For an integration that already depends on the legacy endpoint, Anthropic provides a guide titled "Migrate from the Claude Enterprise usage and cost reports."